The Research Agent is an example in the `claude_agent_sdk` folder of `anthropics/claude-cookbooks`, Anthropic's GitHub repository. That folder holds recipes for building agents with the Claude Agent SDK. The file `research_agent/architecture_diagram.md` lays out the agent's architecture, which is simple and has three main parts: a user, one Research Agent, and a set of tools. The user connects to the agent, and the agent connects to the tools. Only one agent appears in the diagram.